**Q: New to this. What do I actually run on my side for an MCP tunnel, and what is this "cloudflared" thing?**

For MCP tunnels on Claude Platform (research preview on the Claude API), you run a tunnel stack inside your network. It has two components: cloudflared and the proxy. The first, cloudflared, is the open-source tunnel connector made by Cloudflare. It dials out to the tunnel edge, with connections that are outbound only, and then carries encrypted traffic from Anthropic to your proxy. The second, the proxy, is Anthropic's routing component, which hands each request on to the right private Model Context Protocol (MCP) server. A request therefore travels from Anthropic through cloudflared to the proxy, and from there to your server.